A startup's lead developer notices that the secret value tied to his organization's webhook receiver was pasted into a shared chat channel. He wants a fresh value and wonders whether the previous one keeps working for a while.

It does not. The Claude API's beta organization Webhooks API replaces an organization webhook endpoint's signing secret with this request:

```
POST /v1/organizations/webhooks/{webhook_endpoint_id}/regenerate_signing_secret
```

Two conditions shape how he should run it. The old secret stops working immediately, so there is no overlap period, and anything that relies on the old value needs the new one right away. The new secret is also returned only in the response to this regenerate call, so he has to capture and store it from that response. He fills in `{webhook_endpoint_id}` with the affected endpoint's ID and has his receiver's configuration ready to update before he sends the request.